**Q: Who is allowed to build MCP servers? Is it restricted to one company?**

There is no such restriction. Anyone can create an MCP server implementation for Model Context Protocol (MCP), the communication layer that provides Claude with context and tools. An MCP server is an interface to an outside service that exposes tools, prompts and resources in a standardized way. Often the service providers themselves make their own official MCP implementations. As a hypothetical example, AWS might release an official MCP server containing tools for its various services. A server you connect to could therefore come from the provider of the service or from someone else who implemented one.